**Q: I was told Claude Code's agent view only links a PR if it already exists when the branch is pushed. My session pushes first and then creates the PR via the GitHub REST API. Am I out of luck?**

You aren't, because the pull request doesn't have to exist at push time. When Claude pushes to a branch or runs `gh pr checkout`, Claude Code looks the branch up with `gh pr view` and links its open pull request to the session's row in agent view (`claude agents`, research preview).

Claude Code retries that lookup after up to five later `git`, `gh`, `glab`, or `curl` commands run in the same directory. A pull request created after the push, including one Claude creates through the GitHub REST API, is linked once a retry finds it.